After a wrist injury, Amara edits her thesis chapters without a mouse, and she keeps getting stuck in the body text with no clear route to the title or the buttons. Claude Docs has keys for these moves that work anywhere in a doc. Escape takes her out of the text. Tab or Shift+Tab carries her between the title and the body. To reach the formatting toolbar, or the actions of the block her cursor is in, she has three choices on a Mac: F6, Cmd+F6, or Option+F10. On Windows the matching choices are F6, Ctrl+F6, or Alt+F10. Tab has other jobs in certain places: it indents on a list line and moves to the next cell in a table.